Hannah builds an MCP server for a veterinary clinic, with one tool that looks up appointments and another that creates them. She wrote the descriptions in a hurry, and both say roughly "handles appointments". The code passes her tests, so she is tempted to move on.

Those descriptions matter, because Claude decides which MCP tool to call by reading each tool's name and description. The MCP Inspector lets Hannah read the list the way Claude would: once the server is connected to Claude Code, Claude chooses from this same list. In the browser it appears in the Tools tab, and on the command line the Inspector prints it.

She should check two things: that every tool she wrote appears in the list, and that each description says clearly what that tool does. Her two near-identical descriptions need rewriting.